When the festival season ends, an events company's cleanup script should wipe the seasonal guidance that Claude follows in Slack. The developer is weighing two ways to say "nothing": a null value or a zero-length string.

In the Claude Tag API's Update Bundle request, either value in `instructions` clears a Bundle's instructions (a Bundle is the setup attached to Slack channels or workspaces). The empty string is the one to send:

```json
{
  "instructions": ""
}
```

Some clients leave a `null` field out of the request, and a left-out `instructions` field changes nothing, so the festival guidance would remain stored. A string of spaces is no substitute, because non-empty text with no visible character returns `400`. C# and Go call the field `Instructions`. The Claude Tag API is a beta open only to Claude Enterprise organizations.